# Forum thread: "Is structured outputs still experimental anywhere?"

**marek_b:** We're planning a parser that needs Claude to answer in JSON that matches our schema. I understand that's structured outputs. Is it stable, or only on the Claude API?

**lin.dev:** It's stable on seven platform listings. Besides the Claude API, those are Claude Platform on AWS, Amazon Bedrock, Amazon Bedrock (bedrock-runtime), Claude Models on Google Cloud (Anthropic managed), Claude Models on Google Cloud (Google managed) and Microsoft Foundry.

**marek_b:** Good. We'd like to try Fable or Mythos. Which versions work?

**lin.dev:** Both families are supported at 5, 5-1 and 5-2. The IDs are `claude-fable-5`, `claude-fable-5-1`, `claude-fable-5-2`, `claude-mythos-5`, `claude-mythos-5-1` and `claude-mythos-5-2`. `claude-mythos-preview` supports it too.

**marek_b:** Do I append a date to those?

**sofia_r:** Not to those. Of the supported IDs, just `claude-opus-4-5-20251101` and `claude-haiku-4-5-20251001` end in a date.

**marek_b:** We write Python. Where does the schema go?

**sofia_r:** In the Anthropic Python SDK you call `client.messages.parse()`, hand your Pydantic model to the `output_format` argument, and pick up the result from `parsed_output` on the response.

**marek_b:** One more out of curiosity. I saw that zero data retention eligibility is "qualified". What gets kept?

**lin.dev:** Only the JSON schema is cached. Your prompts and Claude's outputs aren't stored. The schema can stay cached for up to 24 hours, and that period runs from the last time the schema was used, not from the first. Also note that restrictions apply to Covered Models.